**Limiting where Claude's shell commands write and connect**

Suppose you want the shell commands that Claude runs in Claude Code to write only in certain places and to reach only certain websites and servers. The feature that applies both restrictions, on write locations and on network connections, is called Bash sandboxing. One caveat comes with it: although it narrows what commands can reach, Claude Code's Bash sandboxing is not a security boundary.